**`was not sent SIGKILL`**

`was not sent SIGKILL`, printed by `claude daemon stop` on macOS or Linux, means the old process wasn't stopped. Run the stop command again. If the process remains, inspect it:

```bash
ps -ww -o args= -p <pid>
```

Claude Code started with `daemon` is a supervisor, the process that runs background sessions for agent view (research preview), and in that case you run `kill -9 <pid>`. Leave anything else alone. Run `claude agents` afterwards, and if it can't start a supervisor, delete `~/.claude/daemon.lock`.